Marisol is building the chat window for a language tutoring app. Her code handles the preview object that comes with the start of an event, and she needs to know how many kinds of preview to plan for.

The Claude Managed Agents beta Sessions API defines this as `BetaManagedAgentsStartEventPreview`, a union with two members. A start event preview is either a `BetaManagedAgentsAgentMessagePreview` or a `BetaManagedAgentsAgentThinkingPreview`:

```
BetaManagedAgentsStartEventPreview =
  BetaManagedAgentsAgentMessagePreview or BetaManagedAgentsAgentThinkingPreview
```

Marisol writes two handlers, one for the agent message preview and one for the agent thinking preview. The same API defines `BetaManagedAgentsDeltaType` with a similar pair of values, `"agent.message"` and `"agent.thinking"`.